**Review quiz: phases, results and agents in workflow runs**

These questions concern dynamic workflows in Claude Managed Agents (beta). A workflow run declares `phases` on `workflow_run.created` and reports its outcome in `result` on `workflow_run.status_ended`.

**1. Two phases share the name "review". How does a client tell them apart?**
By `id`, since names aren't guaranteed unique. A `workflow_run.phase_ended` is matched to its start through `phase_started_id`, never by position.

**2. Is one-at-a-time, in-order execution guaranteed?**
No, it is today's behavior. Clients should accept an empty list, overlapping phases, a started phase that isn't listed and a listed phase that never starts.

**3. What is guaranteed?**
Every started phase ends, and one still open at the run's end gets `phase_ended` ahead of `status_ended`. If the session has been archived, both are missing from the stream and are read by listing the session's events.

**4. All started phases ended and the result is `completed`. Did the work pass?**
Unknown. `completed` means the workflow finished, and phase events show only which phase is open. Listed phases may even have been skipped with nothing sent.

**5. A result has a `type` the code has never seen. What now?**
Switch on `result.type` first and treat the new value as a run that ended some other way. An unfamiliar `result.error.type` under `"error"` is a generic failure. `result.error.message`, a short server-written sentence without run content, is safe to log.

**6. A run thread's `agent` lacks `id`, `version` and `multiagent`. Why?**
It is an inline agent (`type: "inline"`) showing the workflow's `name`, `description` and `system`, with other fields reflecting what it runs with. An agent from `workflows.predefined_agents` shows its snapshot, as on a roster thread, distinguishable only by `workflow_run_id`.